Halting every request through a workspace and losing access to its files and batch results, with no way back, is the cost of archiving it on Claude Platform. That cost is unavoidable when you need to delete an end customer's user profile that is attached to workspaces, because each of them must be archived first. You can archive in the Claude Console or, with admin access, through the Admin API. Until that's done, a `400` is the response to `DELETE /v1/user_profiles/{id}`.